**Keeping a fresh JWT-SVID in a file**

An application that authenticates to the Claude API with a SPIRE identity can read its token from a file, as long as something keeps that file current. The job involves talking to the SPIRE Agent socket, requesting a JWT-SVID (the signed workload identity token) for the chosen audience, saving it, and replacing it ahead of expiry. The sidecar utility that does this is spiffe-helper, which operates as a daemon by default.